At a museum, the audio-guide script generator ran without trouble in the Anthropic organization's default workspace. The developer then pointed it at a newer workspace made for the exhibits team and found that the generator's machine identity could not act there.

The cause is workspace membership. Every Anthropic service account (`svac_...`, a named non-human identity at the organization level) is a member of the organization's default workspace, which is why the first setup needed no extra step. Acting in any other workspace requires adding the service account as a member of that workspace, so the fix is to add it to the exhibits workspace.

Changing the credential type does not avoid this step. The requirement applies to federated tokens from Workload Identity Federation and also to service account keys scoped to the organization. For a federated token, the exchange itself fails when the membership is missing.